A mismatch between a privacy policy and a Data Processing Agreement (DPA) usually points to a stale policy, not a faulty DPA, though someone needs to fix one of them. Claude is directed to flag such conflicts in three places: processing purposes in the DPA that the policy omits, clauses resembling a sale under CCPA where the policy states "we never sell data", and a subprocessor list that departs from the categories the policy names. Neither document should promise what the other doesn't cover. This is the consistency check in Anthropic's `dpa-review` skill, from the claude-for-legal repository's privacy-legal plugin.